**Q: What is Jamf ultimately trying to change with its Claude program, and how did it plan to check on that at year's end?**

Melissa Dunham, Jamf's Senior Director of Information Technology, framed the goal as a change in outlook. "It's a completely different mindset we're trying to cultivate," she said in Anthropic's case study on Jamf. She said the point was not just "go use a new tool" but "thinking differently about how you work, and what your time is actually for." At the time of the case study, Jamf planned to close the year by asking each team a simple question: what did you free up, and what did you do with it?